**Q: I was poking around the Anthropic Terraform provider's agent data source and couldn't find anything inside `all` or `none` for the web_fetch tool-result settings. Where's the list of tools?**

There isn't one in those two attributes. In the `anthropic_beta_agent` data source, the web_fetch `url_sources` blocks `client_tool_results` and `server_tool_results` describe which tool results supply URLs that a Managed Agents agent may fetch. Their `all` and `none` attributes have empty nested schemas with no fields. A `tools` list appears only under `except`, which names the tools whose results do not contribute URLs, and under `only`, which names the tools whose results do. The provider is in public beta.